Confirming that an interactive PDF form works before sharing it means clicking into its fields, opening its dropdowns and checking the tab order. These tests have to be run on the downloaded PDF file. What Claude displays in the conversation is a preview of the visual design, so anyone who has Claude build a fillable form should download it and test it ahead of distribution.